## Three failure modes behind `eager_input_streaming`

`eager_input_streaming` is a Claude API tool setting that streams a tool's input while Claude generates it. With it enabled, the server no longer validates that input, and the Python SDK's tolerant parser handles whatever arrives. Bad input then shows up in one of three ways:

| Input | What the parser does | What the application does |
|---|---|---|
| Truncated | Returns a partial object | Checks `stop_reason == "max_tokens"` |
| Malformed JSON | Can return a silently truncated object | Validates the parsed input before running the tool |
| Not parseable at all | Raises `ValueError` | Catches it around the stream iteration |